**Welcome note for a developer joining a team that builds on the Claude API**

Hi Tomás,

Before your first ticket, here is how our Claude setup is arranged.

We have a Claude Console organization. That is the kind of organization meant for building with the Claude API, and our administrator runs it from the Claude Console at platform.claude.com/settings/organization. Some companies link an organization like this under a parent organization, which holds several linked organizations together. That link is optional, and ours stands alone.

You will hold more than one role. The first is your organization role, of which every member gets exactly one. Yours is developer, and admin is another example. Separately, you get a workspace role in each workspace you can use. A workspace is a subdivision of the organization: everyone's organization comes with a default one, and ours has two more, named Search and Support. With access to both of those, you will have one organization role and a workspace role in each.

Pay attention to workspaces when you test. A Developer API key may be able to call Claude in a single workspace or in several, but any one request executes in just one of them. If that request creates a file or a batch, the file or batch remains in the workspace where the request ran.

Not everything that calls Claude here is a person. Our indexing program has its own identity, called a service account, which is an identity for a program instead of a human. Code acts as a service account in two cases: when it uses a service account key, and when it uses Workload Identity Federation. So when a teammate says "the indexer made that call," they mean the service account did.

See you Monday,
Hana